**Handling 5–15 minute waits with QuickDesign**

Five to fifteen minutes is the common duration of a video generation or an Advantage+ ad batch, according to the README of the QuickDesign CLI. Since no webhook calls back to the user's machine and the tool relies on polling alone, a user chooses among three approaches. One is to wait in the foreground. Another is to start the job, walk away and resume afterwards. The third is to background it with `nohup quickdesign video generate ... --wait -o ./out.mp4 > job.log 2>&1 &` and watch progress with `tail -f job.log`.